**Q: What are the exact tool names for numbers and contacts in the Synthflow connector? I keep mistyping the pooling ones.**

The two pooling names differ in a way that's easy to miss: the attach tool uses the plural "numbers" and the detach tool uses the singular "number". The Synthflow connector in the Claude marketplace, which manages AI voice agents that make and take phone calls, includes these tools for phone numbers, phone books and contacts:

```
attach_phone_numbers_to_agent_pooling
detach_phone_number_from_agent_pooling
create_phone_book
delete_phone_book
create_contact
```

The first two attach phone numbers to agent pooling and detach a number from it. The next two create and delete a phone book, and `create_contact` adds a contact.